# Migration guide: moving real-estate listing photos from links to base64 (Python SDK)

A listings service sends photos to Claude Opus 5.6 on the Claude API as `image` blocks with a `url` source. That source type works while the organization setting **Allow images and PDFs by URL** is on, which is its default. The admin plans to switch it off, so the service has to change first.

**1. Know what would break.** Direct Messages API calls with a `url` image or PDF would fail with `organization_media_urls_disabled`. In a message batch, every such request would get an `errored` result. A Claude Managed Agents session would not stop; the agent would continue without the linked files, including ones sent earlier, and re-enabling the setting would not restore them. They would have to be sent in a new message.

**2. Embed the image.** Here `photo_data` is a base64-encoded JPEG.

```python
client = anthropic.Anthropic()
message = client.messages.create(
    model="claude-opus-5-6",
    max_tokens=1024,
    messages=[
        {
            "role": "user",
            "content": [
                {
                    "type": "image",
                    "source": {
                        "type": "base64",
                        "media_type": "image/jpeg",
                        "data": photo_data,
                    },
                },
                {"type": "text", "text": "Describe this room."},
            ],
        }
    ],
)
```

**3. Recheck the limits.** Accepted types are JPEG, PNG, GIF and WebP. On the Claude API each image can be 10 MB base64-encoded, and the whole request can be 128 MB. A request holds at most 600 images, or 100 on models with a 200k-token context window. Past 20 images, a stricter dimension limit applies to every image, so keep both sides at 3,000 px or less.

**4. Use `file_id` for large galleries.** Uploading through the Files API and referencing each `file_id` keeps payloads small, and it also works with the setting off.